**Prompts that lead to reasoning before a tool call**

An event planner's nephew, Jonah, is prototyping an assistant for her business. He tests it with "what's the weather in Paris?" and finds that Claude calls the weather tool immediately, with no reasoning to look at, even though he enabled thinking.

That is typical of adaptive thinking on Claude Sonnet 5.5. A bare request like his usually goes straight to the tool call without thinking. Giving Claude a small decision that hinges on the tool's result makes it reason first. In the Anthropic Python SDK, Jonah swaps in a message such as:

```python
user_message = {
    "role": "user",
    "content": "I'm hosting an outdoor dinner in Paris this evening and deciding whether to move it indoors. Work out what you need to check, use the tool, then give me a recommendation with your reasoning.",
}
```

He also passes `thinking={"type": "adaptive", "display": "summarized"}` so that the reasoning has readable text.